**Anthropic-managed git behind a self-hosted Agent Proxy**

Anthropic-managed git means Anthropic makes a Claude Tag session's GitHub requests. When a session uses it, the self-hosted Agent Proxy (public beta) decrypts requests to github.com and to GitHub's API, upload, and archive hosts, then sends each to Anthropic whole. Anthropic makes the request as the session's GitHub identity. Requests to a GitHub Enterprise host your organization registered with Claude can be included, even when all the session's repositories are on github.com. Tools other than git are relayed too when they trust the proxy's interception certificate authority (CA).